Analytics Agent is a plugin made by Atlan and listed in the Claude marketplace, where it appears under two categories: Data and Databases. According to Atlan's listing, the plugin builds an agent that answers a user's data questions. That agent can be built on a demo or on the user's own data.